**Should I act on the metadata endpoint warning at boot?**

*Claude apps gateway logs a boot warning that the metadata endpoint is reachable and suggests an egress NetworkPolicy. We run GKE with Workload Identity, so I'm about to block `169.254.169.254`. Good idea?*

Don't do it. On a GKE cluster with Workload Identity, the mechanism that gives pods a Google service account's credentials, the gateway pod must reach the metadata server at `169.254.169.254` to obtain those credentials. An egress NetworkPolicy that blocks that address cuts the pod off from them.

The warning is expected in this configuration. The gateway reports that the endpoint is reachable and suggests a NetworkPolicy, but under Workload Identity the pod needs that endpoint. If you apply egress policies for other reasons, make sure none of them blocks `169.254.169.254`.